Raúl, a junior developer in the summer of 2024, had read plenty about Claude but learned best by doing, and his prompts were still guesswork. He wanted hands-on resources. According to a reference answer in the evaluation set of the Claude Cookbook guide "Retrieval augmented generation" (July 2, 2024), the two main interactive ways to learn to use Claude were the Claude Cookbooks and the Developer Console, including its prompt generator tool. Raúl could work through the Cookbooks and use the Developer Console's prompt generator for his prompts. In the guide's recorded run, the Claude 3.5 Sonnet judge failed an answer that mentioned the Cookbooks but pointed to documentation and a "More Resources" section in place of the Developer Console.